A teaching assistant is preparing laptops for a workshop where students will run agent sessions in cloud containers started by a webhook. She wants a checklist so nobody gets stuck on a missing tool in the first ten minutes.

For the Daytona demo in the anthropics/claude-quickstarts repository, which gives each managed-agent session its own Daytona sandbox, the requirements are:

- Python 3.11+
- a Daytona API key
- the `ant` CLI, version 2.0 or later
- `jq`, which the demo's commands use to read resource IDs out of `claude-lock.json`
- authentication with Anthropic, in one of two ways

For that last item, each student either runs the login command once or exports `ANTHROPIC_API_KEY` in their shell:

```sh
ant auth login
```